Small teams with limited resources can now make data-backed decisions that once needed dedicated analytics specialists, because AI agents automatically find trends and opportunities that brands could not uncover by hand. That claim is about Triple Whale's Claude-powered agents, and it was made by the company's Director of Product Marketing, Anthony DelPizzo, in Anthropic's case study.